Building and delivering customized client investment solutions at scale was becoming easier, Anthropic said on November 9, 2026, thanks to how one business organized its people. Technology and product experts worked in small, empowered teams with the colleagues who had the boldest ideas and the deepest business insight. The business Anthropic was describing, in its article on Claude Code, was Asset & Wealth Management at JPMorganChase.